Background compaction, which requests a conversation summary without pausing the conversation, has beta status and uses the beta header `compact-2026-09-04`. The beta is offered on the Claude API, Amazon Bedrock, Claude Platform on AWS, Claude Models on Google Cloud (Google managed) and Microsoft Foundry. Amazon Bedrock `bedrock-runtime` has it in beta as well, with a specific route: calls go through the InvokeModel API, and the beta is sent in the request body. With the Claude Python SDK, the value is passed to `client.beta.messages.create` as `betas=["compact-2026-09-04"]`.